Sommeliers query a wine importer's Go service, where Claude pulls long producer dossiers. The developer wants the dossiers cached but never gets hold of the envelope that wraps the function's output.

That envelope is the `tool_result` block, and the Go SDK's tool runner (beta) exposes no hook for modifying it. One level down is open: the handler builds the inner content blocks, so it can set `cache_control`, the prompt caching marker, on them.

```go
searchDossiers, err := toolrunner.NewBetaToolFromJSONSchema(
	"search_dossiers",
	"Search producer dossiers.",
	func(ctx context.Context, input DossierInput) (anthropic.BetaToolResultBlockParamContentUnion, error) {
		return anthropic.BetaToolResultBlockParamContentUnion{
			OfText: &anthropic.BetaTextBlockParam{
				Text:         findDossier(input.Query),
				CacheControl: anthropic.NewBetaCacheControlEphemeralParam(),
			},
		}, nil
	},
)
```

`DossierInput` and `findDossier` belong to the service. The marker lands on the text block, while the outer block's `cache_control` is not currently settable through the Go runner.